**The last step of my job posts a dataset externally. Does that make it an "outside systems" run?**

*I know Claude Managed Agents scheduled runs that change external records start with `user.message`, so I was about to switch mine over.*

Don't switch. What decides the starting event is whether the run produces an artifact that the grader can score, and yours produces a dataset. A scheduled run that creates a report, a dataset or a PR starts with `user.define_outcome` plus a starter rubric, even if it goes on to email or post the result. The `user.message` advice is for runs whose actual work is changing records elsewhere, such as filing, escalating or closing tickets. This applies to a deployment's `initial_events` in the `managed-agents-2026-04-01` beta.